`readme` is the only tool shown on the Apify connector's listing in the Claude marketplace. It appears under the "Tools" heading of the page at claude.com/marketplace/plugins/apify-connector. Although the listing speaks of thousands of scrapers, crawlers and automations on Apify Store, its list of the connector's tools has just this one entry.